**Twelve people use our in-house Claude tool, all coworkers. A teammate wants to delete the server and put the API key in the front-end bundle. Reasonable shortcut?**

Keep the server. Claude API calls belong on your own back end rather than in code that runs in a browser, and that holds for internal tools too. A credential shipped in a webpage's code can be copied by anyone who can open that page. Once copied, it works for anything the credential allows, not only for what your tool was built to do.

Have the page talk to your back end, and let the back end call Claude with the Anthropic TypeScript SDK. The SDK leaves browser support disabled by default for this reason: to avoid exposing your API credentials.